**Keeping existing servers allowed when you add an IP range**

Listing only a new authorization server's range in an MCP tunnel proxy's configuration drops the RFC 1918 private ranges that Claude Enterprise's tunnel proxy allows by default. Any range that your other servers rely on therefore has to appear in the same list. You need a new entry when a route's address falls outside what's currently allowed, and it should be the tightest range that includes the address. The setting is `upstream.allowed_ips`, placed under `gateway.config` in chart values or in `config/mcp-proxy.yaml` on Docker Compose.